**Turning on artifacts features in Claude Desktop with no relaunch**

An administrator can switch on features for running apps through a bootstrap server, the endpoint that returns each user's Claude Desktop settings, and users need not relaunch. From 20.10192.0 this covers enabling `artifactsSlidesEnabled`, `artifactsDesignEnabled`, or `artifactsEnabled`, plus a change to `autoModeEnabled`. Bundling the edit with a restart-requiring change delays a newly enabled feature until the restart. Egress allowlist edits have applied live since 20.3155.0. The restart-free group also includes the token limit, display name, banner, and the timing keys `configRecheckIntervalMinutes` and `relaunchEnforcementHours`.